MCP servers that you list for workload authorization grants (beta, self-hosted Claude Managed Agents) receive the OAuth access tokens that your server obtains for its agents. Each receiving server is able to use a token or hand it to someone else. It can also place the token in a tool result, and tool results become part of the session history. List an MCP server only when you trust whoever operates it.